**`ant messages create` on Amazon Bedrock**

`ant messages create` sends a message to Claude, and with a Bedrock region set, the latest `ant` CLI version delivers it to `bedrock-runtime`. This command calls Claude Opus 5.6, whose data retention requirement must be met first:

```bash
ANTHROPIC_BEDROCK_REGION=us-west-2 ant messages create \
  --model global.anthropic.claude-opus-5-6 \
  --max-tokens 1024 \
  --message '{role: user, content: "Hello, world"}'
```

The CLI's default API version is `2026-10-21`. Claude models numbered 4.6 or lower don't support that version on Amazon Bedrock. For those models, supply a request body on stdin with `anthropic_version` set to `bedrock-2023-05-31`.